Once a trace of Claude Platform activity reaches a third-party observability provider, that provider is the one holding it, outside Anthropic, and the provider's retention and access controls apply. Traces get there because Anthropic sends them to an OTLP/HTTP endpoint that the organization named, in line with the organization's provider terms and access controls. The step that starts this flow is adding a telemetry destination for OpenTelemetry.